# Timeline: Claude models at Doppel

These milestones come from Anthropic's customer case study on Doppel, a company whose platform stops phishing and other social engineering attacks.

**June.** In an early test, Doppel pointed its investigation agent, then running on Claude Sonnet, at a suspicious subdomain. It had zero detections, and every scanner read it as an error page. The agent tried a fabricated subdomain and saw it resolve to the same IP address, identifying that the attacker used wildcard DNS to create a separate lure for each victim. It also flagged the "410 Gone" error page as a decoy because the page was still loading content. Starting from that one URL, the agent mapped a dozen lures aimed at employees of specific companies and identified the single abuse report that would take them all down.

**October 5 to 14, 2026.** Doppel ran a deep-pivoting test, in which investigations follow a threat actor's traces to related domains, with Claude Opus and Claude Sonnet on the same alerts. The case study reports about three times as many distinct domains found with Claude Opus, each costing about 30% less.

**November.** Doppel moved its self-healing loop, the system that diagnoses detection misses and proposes fixes, from Claude Opus to Claude Fable. "Claude is a strong fit for the work that requires deep reasoning and cybersecurity judgment," said Doppel Machine Learning Engineer Victor Luo.

**As of December 2026.** Accuracy on Doppel's sealed holdout set, which models are never tuned against, had risen from about 90% to 97%. The case study also reports that Doppel cut legitimate emails flagged as malicious by about 68%, with no dip in malicious recall, meaning the share of malicious email caught.